**Q: I've installed a bunch of Claude Code plugins with no questions asked, but today one stopped and asked "Run this command now?". Why is this one different?**

The difference lies in that plugin's marketplace entry. Most plugins go through `claude plugin install` without any prompt. Claude Code pauses in two cases: when the entry runs a command to install the plugin, or when it sets a `headersHelper` for the plugin's download. In either case it prints the command first, so you can read it, and then asks:

```
Run this command now? [y/N]
```

If you decline, nothing new is installed and the exit code is `1`. To accept the displayed command without being asked, pass `-y` from your own terminal.